Rosalind administers Claude Enterprise for an architecture firm. Her organization keeps its own catalog of Plugins for drafting staff, and she wants one call that decides how everything in that catalog gets installed, instead of touching items one at a time.

The Plugins API in the Claude API has an endpoint for this, Update Plugin Marketplace: `POST /v1/organizations/plugin_marketplaces/{marketplace_id}`. It sets the default installation setting of a plugin marketplace that belongs to the organization. Rosalind puts her marketplace's ID in the path, sends the chosen value in the body as `default_installation_preference`, and authenticates with an Admin API key carrying the `write:plugins` scope. The method is `POST`, even though she is changing an existing marketplace. A member's personal marketplace is out of reach here and returns 403, and only Claude Enterprise organizations without HIPAA readiness enabled can use the API.